**Q: I came across tres-wallets-upload in the TRES Finance plugin for Claude Code. What is it for, and when does it kick in?**

It brings multiple on-chain wallets or exchange accounts into Tres Finance. The skill ships in the TRES Finance plugin for Claude Code, in the anthropics/claude-plugins-community repository on GitHub, and accepts input either from a CSV or Excel file or typed by hand. According to its description, it is meant to be used whenever a user wants to add, onboard, import, upload or ingest wallets, or connect exchanges into Tres. The description also says to always trigger it for wallet onboarding, wallet data ingestion, or any request to "add wallets to Tres".